Anything, a startup whose AI agent builds software for non-technical users, ran structured model evaluations before choosing Claude. The criteria were compliance with user instructions, the ability to build relatively complex applications, performance across many rounds of tool calling and error correction in long conversations, and precision and recall with minimal hallucinations. In Anthropic's case study, co-founder Marcus Lowe said: "Claude models came out on top in those evaluations, so they became the best fit for our agent architecture."